A brewery's inventory dashboard is written in-house, and its developer wants to try one hand-signed request to Claude through AWS. The signing tool asks for two things she doesn't know: a host and a service name.

For Claude Platform on AWS, the Anthropic-operated service on AWS infrastructure, a single string answers both. Requests are signed with SigV4, the AWS signing scheme, under the service name `aws-external-anthropic`. The same string begins the endpoint host:

```
https://aws-external-anthropic.{region}.api.aws/v1/...
```

Replace `{region}` with the AWS region. That is the same value an SDK client reads from `AWS_REGION`, and it is required, with no default fallback. In the signing tool she enters `aws-external-anthropic` as the service name and builds the host from `aws-external-anthropic`, her region and `api.aws`.